**Q: New to this. If the agent deletes a file under `/mnt/memory`, it disappears from the server's store right away, yes?**

No, deletes are delayed. In the claude-quickstarts docker-memory demo, the Python SDK syncs a session's memory store between the server and a directory in the container, such as `/mnt/memory/user-preferences`. A local delete reaches the server only after the file has stayed gone for 30 seconds and the SDK has re-checked it. The delay matters most when the whole memory directory gets wiped. In that case the SDK downloads the files again from the server, and the wipe does not empty the store.